**Q: I set `DISABLE_TELEMETRY=0` in Claude Code because I figured zero means "don't disable". A colleague says that's backwards. Who's right?**

Your colleague is. `DISABLE_TELEMETRY` belongs to a group of Claude Code variables that check only whether they are set, not what the value says. Any non-empty value, `0` included, turns the variable's behavior on. These four work that way:

* `CLAUDE_CODE_DISABLE_NONESSENTIAL_TRAFFIC`
* `DISABLE_TELEMETRY`
* `DISABLE_ERROR_REPORTING`
* `CLAUDE_CODE_TMUX_TRUECOLOR`

To turn the behavior off, unset the variable or set it to an empty value:

```bash
unset DISABLE_TELEMETRY
# or
export DISABLE_TELEMETRY=""
```

Claude Code reads shell variables at startup, so the change applies the next time you launch `claude`.